**A download error from an offline Claude Desktop install on Linux**

A download error on a Linux device that runs the offline package of Claude Desktop on third-party (3P) can mean that a packaged file is damaged. The app tried to fetch a replacement from `downloads.claude.ai` and the network blocked that host. This attempt happens without the `disableAutoUpdates` setting. Treat the error like a damaged-file message: reinstall the package and restart the app. Use `sudo apt install --reinstall ./claude-desktop-offline.deb` with the installed version's `.deb`, or `sudo apt-get install --reinstall claude-desktop` if your own apt repository supplies the package.